**MCP server permissions**

Each Model Context Protocol (MCP) server, the component through which an application makes its tools and data available to AI, requests specific permissions to allow Claude to access it. The user decides the outcome and can approve or deny that access. Permissions can also be revoked at any time. Anthropic described this arrangement in its October 31, 2025 article "What is Model Context Protocol?"